**Server-side compaction and context editing under preserved thinking**

Server-side compaction and context editing are the preferred ways to shorten a long Claude API conversation on models with preserved thinking, such as Claude Fable 5.1 and Claude Opus 5.5. Preserved thinking binds each `thinking` block's `signature` to the `system` prompt, the `tools` and the messages before it. The check compares the conversation as the client sent it, so threshold compaction and context editing do not count as edits. After a threshold compaction block, the check on `messages` restarts. The `system` prompt and the `tools` remain checked across that block.